An incident-response chatbot for server outages sends `speed: "fast"` requests to Claude Opus 5.6 on the Claude API. As a homemade fallback, the developer reroutes to Claude Opus 5.5 with the same setting whenever a fast mode rate limit 429 arrives, but the rerouted calls get refused too.

Fast mode requests have rate limits separate from the standard ones. On platforms where both models have fast mode, Claude Opus 5.6 and Claude Opus 5.5 share a single fast mode rate limit. Switching between the two adds no capacity there.

The chatbot should budget fast mode traffic for both models as one total. The 429 includes a `retry-after` header giving the seconds to wait. The limit is shown on the Rate limits page in the Claude Console, and the `anthropic-fast-*` response headers track usage against it.